**Timeline: AI at KPMG, as told by Todd Lohr**

Todd Lohr has worked on KPMG's AI capabilities for more than a decade. As KPMG US Vice Chair and Head of Client Technology & Innovation, he concentrates on getting AI to clients through products and platforms. In an interview that Anthropic published on claude.com on November 23, 2026, about adopting frontier AI while building safeguards, he divided the firm's AI work into three phases. All periods below are counted back from that interview.

**Ten years earlier.** KPMG's focus was predictive analytics, machine learning, and "very bespoke applications of LLMs" (large language models) for clients.

**The last three years.** The defining work became bringing general intelligence to two groups, KPMG's clients and its own workforce.

**At the time of the interview.** Lohr called this "another pivot point." The strategy is to embed KPMG's industry and domain knowledge, such as tax and legal, into AI platforms and products. He said KPMG was working with partners like Anthropic on helping clients disrupt their industries and on disrupting professional services more broadly.

Lohr also described two uses of Claude that were under way at that date:

- **Tax.** KPMG's tax business runs on Digital Gateway, a platform the firm regards as market-leading for delivering services. With Claude integrated into it, KPMG introduced Digital Gateway Powered by Claude. According to Lohr, this brings frontier AI directly into how the firm works and delivers for clients.
- **Cybersecurity.** KPMG was using Claude Mythos to identify system vulnerabilities, and cyber AI more broadly to defend against them. Lohr said the firm was investing heavily in this area alongside partners like Anthropic.